Hyphens are the only punctuation available for joining words in the identifier of an Agent Skill, a package of instructions for Claude. An author who drafted `Code_Review` would rewrite it as `code-review`, dropping the uppercase letters and swapping out the underscore. Digits are allowed alongside lowercase letters, and the result must avoid reserved words, stay within 64 characters and contain no XML tags. These validation rules belong to the `name` field in the YAML frontmatter of `SKILL.md`.